`--defer-shutdown-max-min <n>` changes how a Claude Code self-hosted runner reacts to its first `SIGTERM` or `SIGINT`. Instead of draining, the runner keeps serving the sessions already attached to it; N minutes later it releases any that remain and exits. The default, `0`, disables this. Raise your host's stop timeout before setting it. The variable form is `SELF_HOSTED_RUNNER_DEFER_SHUTDOWN_MAX_MS`, in milliseconds, and the option requires Claude Code v2.1.238 or later. Self-hosted environments are in public beta on Team and Enterprise plans.

```bash
claude self-hosted-runner --environment-secret-file <path> --defer-shutdown-max-min 10
```